**Lawstronaut: a legal data plugin in the Claude marketplace**

Lawstronaut is a plugin listed in the Claude marketplace. It connects Claude to the Lawstronaut MCP, where MCP stands for Model Context Protocol. The listing describes this server as "a fast, developer-friendly Model Context Protocol server," and the data that it serves is legal data. The plugin's page carries an "Add to Claude" button.

The listing gives two figures for the size of the collection. The first is a count of records: Lawstronaut says it offers 52+ million verified legal records, sourced directly from official authorities. The second is a count of jurisdictions, the legal territories whose law is covered. The server is said to reach across 170+ of them.

Within those jurisdictions, the listing names six kinds of material and indicates that there are others:

- legislation
- regulations
- case law
- regulatory guidance
- enforcement actions
- legislative history

The plugin is built for three purposes: AI-powered legal research, compliance workflows and enterprise automation. The listing also puts this in terms of what a user does, saying that users can research, draft, automate compliance and build legal AI workflows with the data.

All of these statements are claims made in Lawstronaut's marketplace listing. Both figures carry a plus sign there, so 52 million records and 170 jurisdictions are stated as minimums and not as exact totals.